Every restart of the Claude apps gateway leaves the same warning in Dmitri's logs, and it names `serve_to_desktop`. He is the on-call engineer at a fintech startup and wants to know whether to fix something or just quiet it.

His managed policies in `gateway.yaml` keep their Claude Code settings under `cli`, the legacy key. While policies use `cli`, a boot warning naming `serve_to_desktop` means those settings are not reaching Claude Desktop's Code tab.

Dmitri has two choices. If the Code tab should be covered, he switches to the `code` key once users' machines meet the conditions for applying `code` settings there; that key needs gateway v2.1.296 or later. If he stays on `cli`, he silences the warning by setting `serve_to_desktop: false` beside `cli` in a policy:

```yaml
managed:
  policies:
    - match: {}
      cli:
        permissions: { deny: ["Read(./.env)"] }
      serve_to_desktop: false
```